A translation-review tool on `claude-sonnet-5-6` logs a successful summarizing call, and its developer marks the step as safe. The trouble shows up one request later, when a recent reply goes back with its reasoning attached.

That timing is expected for compaction with preserved thinking on the Claude API (beta, header `compact-2026-09-04`). If a condition for kept thinking doesn't hold, later requests still accept the compaction block. The thinking in kept turns, those after the block, is what fails, on the first later request that sends it.

Failure can also come earlier. The compaction request runs the prefix check, which compares thinking with the conversation that produced it, on the thinking blocks it carries. A changed `system` or `tools`, or an edited message, can fail that request too. The `prefix_mismatch_behavior` setting governs the outcome; it requires the `thinking-binding-controls-2026-08-01` beta header.